Forty hair salons use the same appointment-reminder product, each with its own workspace. Right now an `if` check in the application code is all that keeps one salon's jobs out of another's workspace.

IAM can enforce that boundary on Claude Platform on AWS. Give each salon's role a two-statement policy:

```json
{
  "Version": "2012-10-17",
  "Statement": [
    {
      "Effect": "Allow",
      "Action": "aws-external-anthropic:*",
      "Resource": "arn:aws:aws-external-anthropic:us-west-2:123456789012:workspace/wrkspc_01AbCdEf23GhIj"
    },
    {
      "Effect": "Allow",
      "Action": "aws-external-anthropic:CallWithBearerToken",
      "Resource": "*"
    }
  ]
}
```

The first statement restricts the role to the workspace named in the ARN; substitute each salon's region, account ID and workspace ID. The second lets the role authenticate with an API key. It is separate because `CallWithBearerToken` does not bind to a workspace ARN. Roles that use only AWS SigV4 authentication can omit it.